**Q: My team inherited a project that uses Claude through the Google managed option on Google Cloud. I assumed we'd have to move to the Anthropic managed one to get the Messages API on every model. True?**

No, the Messages API gives you no reason to move on that count. Claude Models on Google Cloud comes in two variants, one labeled Anthropic managed and one labeled Google managed, and the Claude Messages API is Available for all models in both. It's also stable in both. The Messages API is the direct prompting interface, where you send messages and Claude generates a response. Your Google managed setup has the same availability status for it as the Anthropic managed variant.